**Fields inside `spend_summary`**

`spend_summary` is a nested object in the example response of the Claude API's Get Spend Limit Increase Request endpoint, `GET /v1/organizations/spend_limit_increase_requests/{spend_limit_increase_request_id}`. The example gives it nine fields: `actor`, `amount`, `auto_raise`, `currency`, `period`, `period_to_date_spend`, `scope`, `source` and `spend_limit_id`. Four of them (`actor`, `auto_raise`, `scope` and `source`) are objects in that example, and the other five are strings. The summary is live for the requester while the request is `pending`.